Either side can end a link in Claude Platform OAuth linked billing (beta), and the user profiles API tells them apart for a `disconnected` profile. If the app owner's organization or back end did it, the reason reads `revoked_by_app_owner`. If someone holding the Billing or Admin role in the customer's organization did it, the reason reads `revoked_by_admin`. Other reasons can appear too, since these two are only examples. The field to read is `last_revoked_reason.type`.